Step one is finished at a wedding planning platform: a Terraform configuration has made a workspace for a vendor-matching product. Step two, a separate configuration with the agent, is waiting for a way to sign in to that workspace.

The Anthropic Terraform provider (beta) lets that credential for Claude Managed Agents resources come from either of two places. The first is a login aimed at the new workspace under a new profile name:

```
ant auth login --profile <new name> --workspace-id <id>
```

The second is a federation rule that the workspace-creating configuration makes for that workspace. This option has an extra requirement: the same first configuration must also add the rule's service account to the workspace with `anthropic_workspace_service_account`.

Whichever the developer picks, the second configuration should set `workspace_id` in its provider block, so the provider stops if the credential acts in a different workspace.